**My harness tracks the token budget and a session deadline. Both keep changing. Where do I tell the model so it takes them seriously?**

Send them as mid-conversation system messages: `role: "system"` entries appended to `messages` in the Claude Messages API, on supported models such as `claude-opus-5-6`. They give system-level weight to information that changes too often for the cached prefix, including freshness notes, session deadlines and tool-availability changes. The same mechanism carries state that your application observes, for instance files changed on disk, the user toggling an auto-approve setting, or the remaining token budget dropping below a threshold.

```json
{
  "role": "system",
  "content": "The remaining token budget is below the threshold. Finish the current step and summarize."
}
```

The cached prefix before the message stays unchanged.